**Q: Is preserved thinking safe with async tools? I'd like to reword my wait tool's entry and fix a typo in an old result mid-session.**

Preserved thinking is supported with async tools on the Claude Messages API, but both of those edits are risky. Preserved thinking applies a prefix check to the earlier conversation. Adding the wait tool entry or editing it can fail that check. So can editing a result that comes before a response with a thinking block, which may describe your typo fix.

Normal async traffic is fine. Running results (sent while a call is in progress) and late results (delivered later) are new content at the end of the conversation, so they pass. What follows a failed check depends on the model, so don't assume one model's outcome holds for another.